**Which admin switch governs unattended Cowork tasks**

A nonprofit's administrator wants staff to stop running Cowork tasks in Skip all approvals mode. He adjusts the organization's Claude Code settings, yet the mode stays available in Cowork.

He changed the wrong setting. Claude Desktop v4.29.0 (2026-10-27) made Skip all approvals follow the organization's Cowork setting instead of its Claude Code settings. A device's own Claude Code managed settings still apply, so policy placed on an individual computer continues to count.

The administrator turns Skip all approvals off in the organization's Cowork setting. When an admin turns it or Auto off, tasks in that mode drop to a lower mode at their next start or message, so existing tasks change at that point. This change did not apply to third-party deployments.